Output tokens can rise when the Claude API discards thinking blocks from an edited Claude Sonnet 5.6 conversation, which is why discarding them is only a temporary fix. The behavior comes from `prefix_mismatch_behavior: "drop_block"`, set in `thinking.block_binding` with the `thinking-binding-controls-2026-08-01` beta header. Instead of returning a 400 error, the API removes each thinking block whose preceding system prompt, tools or messages no longer match. To see which blocks were removed, read the array at the top level of the response named `input_transformations` (`inputTransformations` in Java and PHP, `InputTransformations` in C# and Go).